**When Files and Skills reached GA in the TypeScript SDK**

General availability (GA) for Anthropic's Files and Skills APIs was announced for TypeScript users on 2026-08-19. A project that depends on those GA APIs, or that wants the computer use toolset or the browser use toolset, is relying on features that one release introduced. The release in question was version 0.119.0 of the Anthropic TypeScript SDK, which delivered the GA status and both toolsets at once.